A construction-estimating tool finishes a bridge project. The developer doesn't want new agent runs picking up that project's notes or anyone changing them, but isn't ready to throw them away.

Archiving fits. In Claude Managed Agents, those notes live in a memory store, a beta feature that carries information from one session to the next. An archived store becomes read-only and can no longer be attached to new sessions. With the Python SDK, where `store` is the project's memory store:

```python
client.beta.memory_stores.archive(store.id)
```

The step is one-way, since no unarchive operation exists. If the client might reopen the project and need fresh sessions working with this store, the developer should hold off. Afterward, the store drops out of the default store listing and appears only when `include_archived` is `true`. Removing it entirely is a different call, `DELETE /v1/memory_stores/{memory_store_id}`.